**The least privilege principle at Anthropic**

The least privilege principle is the security practice of giving each person only the access that their work requires. Anthropic bases employee access to its systems on this principle. It is one of the organizational security measures that protect the data of consumer Claude users, including those on Claude Free, Pro and Max and accounts from those plans that use Claude Code.